Two columns went empty in the weekly spreadsheet that a university's research-computing team exports from the Claude Admin API: one shows which access group each person belongs to, the other shows the group type of each rate limit. The export had just moved to API version `2026-10-21`.

That version replaced both underlying fields. On members of role-based access control (RBAC) groups, and in the response to removing a member, `group_id` gave way to `rbac_group_id`. On organization and workspace rate-limit entries, and in the response to setting a workspace's rate limits, `group_type` gave way to the nested `group.type`.

In the team's Python export, working on parsed JSON:

```python
member_group = member["rbac_group_id"]   # was member["group_id"]
limit_kind = entry["group"]["type"]      # was entry["group_type"]
```

Scripts that remove members or set workspace limits need the same edits wherever they read the response.